**Q: Someone told me Brex customers hit 94% expense compliance while the industry sits near 70%. Is that right, and how would they manage it?**

Yes, those are the figures in Anthropic's customer case study on Brex, the spend management platform that uses Claude in Amazon Bedrock. The study says the industry standard for expense compliance hovers around 70%, while Brex customers achieve a 94% compliance rate. It credits AI-driven anomaly detection for the difference. That detection reviews 100% of transactions, and it identifies out-of-policy spend at the line-item level, meaning it looks at the individual items within an expense.